Anthropic's discount for verified nonprofits in low- and middle-income countries is about 90%, and it brings a standard Claude Team seat to $3 per user per month. Anthropic launched the discount in September 2026, during the United Nations General Assembly. Two conditions apply: the nonprofit must be verified, and it must be in a low- or middle-income country.